`context.callAgent` lets an action handler in the email-agent demo (`anthropics/claude-agent-sdk-demos`) call the AI. The handler is the async TypeScript function that executes a one-click chat action, and `context` is its `ActionContext`. The CEO summary template passes an object with a `prompt`, which has the email content embedded in it, and a `maxTokens` of 2000. With the type argument `<string>`, the summary comes back as a string.

```typescript
const summary = await context.callAgent<string>({
  prompt,
  maxTokens: 2000
});
```